A sheet-music marketplace reaches Claude through its Google Cloud account, and a sister company reaches it through AWS. A developer supporting both hopes to write one shared checklist for encrypting Claude data under keys the companies hold themselves.

One checklist won't fit, because each platform has its own path for a customer-managed key (CMEK). For Claude Platform on AWS, the developer follows the dedicated steps titled "Set up CMEK on Claude Platform on AWS."

For Claude Models on Google Cloud (Anthropic managed), the developer opens the Claude Console from the Google Cloud console, then follows the steps for using your own key under "Add cloud resources." The required role there is `roles/claude.admin` instead of Organization Admin. No bucket is needed to use a key on Google Cloud, so the marketplace can leave bucket creation off its list. An attached key can't be detached or swapped.